In exchange connectivity, an error that review misses ends up in the market, which is why the trading firm Optiver prefers output that flags uncertainty to a plausible guess. Staying correct across a long chain of work matters to it as well. Many models can handle a single step of the pipeline, CTO Lance Braunstein said, but "Far fewer will do fifteen steps in sequence and still be right at the end, and that's what long-horizon engineering work demands." By Optiver's account, that consistency distinguished Claude, which it used for connectivity in versions including Opus 4.6, Opus 4.7, Fable 5, Fable 5.1 and Opus 5.5.